A person facing a new diagnosis, getting ready for a second opinion, or juggling care among several health systems may want Claude's help with their own medical history. The same holds for someone living with a chronic illness, a health-literate reader trying to make sense of imaging results and clinical notes, or a wellness enthusiast looking for deeper insight into their past. All of these are patients, and patients are the group the HealthEx connector for Claude is built for. It is offered in the United States on the Pro, Max, and Ultra plans.